**Q: How do I turn on a Claude beta feature through AWS? A coworker said it always goes in the request body.**

The body field applies to only one of the three routes:

- **Claude Platform on AWS:** send the `anthropic-beta` header. Beta features pass through, subject to some feature limitations.
- **Amazon Bedrock `bedrock-mantle`:** also use the `anthropic-beta` header.
- **Amazon Bedrock `bedrock-runtime`:** set the `anthropic_beta` field in the InvokeModel request body.

The spelling differs, with a hyphen in the header name and an underscore in the body field. Availability differs as well: on both Bedrock endpoints you can use only the beta features that Amazon Bedrock supports.